Controllers are Morgan Stanley finance staff who, when the firm closes its books each month, trace information across multiple systems to find out why some records don't match. The differences they chase are known in finance as "breaks." Anthropic's December 18, 2026 article on Morgan Stanley's work with Claude described this monthly task as the one that an AI agent, built by Morgan Stanley with Anthropic, helps controllers carry out.